Some tool calls in Marek's transcript viewer never show an answer. He maintains an internal dashboard for a game studio's build agent, which runs as a Managed Agents session on Amazon Bedrock. His code pairs built-in tool calls only with events of type `agent.tool_result`.

The gap comes from that assumption. In the beta List Events endpoint on Amazon Bedrock, the result of a built-in tool call can be either a `user.tool_result` event or an `agent.tool_result` event. Client code should handle both types. Marek widens the type check in his viewer, and he names both types when he filters the request:

```http
GET /anthropic/v1/sessions/{session_id}/events?types[]=agent.tool_use&types[]=agent.tool_result&types[]=user.tool_result
```

A filter that names only one of the two result types can drop results from the list.